**Q: Which ordering guarantees do I really get for phase events in a dynamic workflow?**

Claude Managed Agents (beta) promises two things. Each phase that starts also ends, so a `workflow_run.phase_started` is always answered by a `workflow_run.phase_ended`. If a phase is still open when the run ends, its `workflow_run.phase_ended` comes before the run's `workflow_run.status_ended`.

Archiving changes how you receive them. After the session is archived, neither of those closing events arrives on the stream, so a client that only listens live will see the phase and the run as still open. List the session's events to read the final `workflow_run.phase_ended` and `workflow_run.status_ended`.